**Design note: where Claude memory tool data lives**

The memory tool on the Claude API lets Claude keep files across conversations, and it is a client-side tool. Claude never touches storage itself. It asks for a file operation, and the developer's application carries it out. Memory exists entirely inside that application, so the location and form of the data are decided by the developer's own infrastructure.

*Mapping paths.* Claude addresses its files under `/memories`. That string is a prefix, and the handler (the application code that executes memory requests) translates it into real storage. A per-user directory is one possible mapping, and keys in a database are another. With a database, a request for `/memories/refund_policies.xml` becomes a key lookup.

*Continuity.* A later conversation picks up the same memory when two things hold. The request sends the same `tools` entry, which is `{"type": "memory_20250818", "name": "memory"}`, and the handler serves the same store. In a per-user design, the handler therefore needs to resolve a returning user to the directory that user had before.

*Containment.* Every memory operation should be confined to the `/memories` directory. This safeguard is called path traversal protection, and it belongs in the handler, which must reject paths outside that directory.

*Retention.* The memory tool is eligible for zero data retention (ZDR), with restrictions that apply to Covered Models. As the memory storage sits on the client side, the developer controls how long the stored data is retained.